Three things go wrong, by Anthropic's account, when an agent's credentials are not tied to that agent alone. Removing one agent's access requires replacing the key that all of the agents use, the access that agents receive often exceeds their needs, and the systems being called have no way to tell which agent made the call. Anthropic listed these problems on December 8, 2026, when it introduced support for Workload Authorization Grant (WAG), an open standard for agent access built on OAuth.